**Q: Our process monitoring shows Claude Desktop launching `/usr/bin/ssh` on Macs where a different ssh is first on the PATH. Does that mean it's opening connections with the wrong client?**

A: Not necessarily. On a Mac where `sshClientPath` is unset, meaning that no `ssh` program has been pinned, Claude Desktop runs `/usr/bin/ssh` to read the user's SSH configuration. That run makes no connection. A `/usr/bin/ssh` process started by Claude Desktop on macOS can therefore be only a configuration read, while the first `ssh` on the `PATH` connects the SSH remote session. Separate cases exist in which `/usr/bin/ssh` does more, such as when macOS denies the first `ssh` access to the local network (Claude Desktop 2.9939.2 or later).